Three events can leave an object real on Claude Platform yet absent from Terraform state when you use Anthropic's Terraform provider. Two of them are failed creates: a server error and a dropped connection. The third is an interrupted `terraform apply`, which carries exactly the same risk. Whichever one happened, search for the object and bring it into state with an import if it turns up.